A configuration file in an e-learning quiz generator lists which Claude models qualify for discounted retries after a refusal. The developer copied the list from a Claude API deployment, Mythos entries included, and is now deploying to Claude Platform on AWS.

The copied list is too long for that platform. The discount is fallback credit, a beta feature of the Messages API: a refusal returns `fallback_credit_token`, and a retry on another model that sends it pays the read price for what the first model read from its cache. On Claude Platform on AWS it is in beta for eight models: Claude Fable 5.2, Claude Fable 5.1, Claude Fable 5, Claude Opus 5.6, Claude Opus 5.5, Claude Opus 5, Claude Sonnet 5.6, and Claude Sonnet 5.5.

Claude Mythos 5.2 and Claude Mythos 5.1 aren't listed there, so remove them. Send `fallback-credit-2026-07-01` on both the first request and the retry.